The cache duration in Claude prompt caching, either 5 minutes or 1 hour, should be picked at the start of a conversation. In Anthropic's test, adding a turn at the 1-hour duration to a conversation already cached at 5 minutes caused the whole prompt to be written again, one time. At 100,000 tokens on Claude Opus 5.5 that write cost $0.80 USD, while a turn that read from the cache cost $0.02 USD of input.